Model calls are the requests that a self-hosted Claude Managed Agents server makes to its inference provider, the service that answers them. Each one includes the conversation up to that point. This covers the prompts, the inputs given to tools, and the results that tools returned. The Claude API is the default inference provider, and another can be configured.